An Admin API key cannot register an OIDC issuer for workload identity federation in the Claude API. What the caller needs instead is an OAuth access token scoped to `org:admin`, sent as a bearer token in the `Authorization` header. Running `ant auth login --scope org:admin` yields such a token, and a workload identity federation rule is the other way to obtain one. This requirement applies to `POST /v1/organizations/federation_issuers`, the beta Create Federation Issuer endpoint.